"Which of our add-ons does anyone actually open?" asks the head of training at a car dealership network on Claude Enterprise. The developer's first draft calls `GET /v1/organizations/plugins` and hunts through the response for run counts. That call belongs to the Plugins API, which handles inventory and management, so it is the wrong place to look. Reporting on which plugins and skills members use, and how often, comes from the Analytics APIs.

The draft has a second gap. Salespeople also use plugins that Anthropic publishes, and those never appear in the list because the Plugins API does not inventory them. Their usage is reported by the Analytics APIs as well. The developer therefore takes the usage numbers from the Analytics APIs and keeps the Plugins API call for the organization's plugin inventory.